**Citing DeepResearch Bench II in an internal report: what should the footnote say?**

I need a reference and any caveats for the Claude numbers.

**Answer:** Cite Li et al., "DeepResearch Bench II: Diagnosing Deep Research Agents via Rubrics from Expert Report," arXiv:2601.08536, 2026. The full benchmark has 132 research tasks across 22 domains, graded against binary rubrics derived from experts. Anthropic's cost-and-intelligence guide measured Claude on a 50-task subset drawn from all its themes, half in English and half in Chinese.

Add two caveats. Claude Opus 4.6 was the judge, under the benchmark's rubric protocol, whereas the original benchmark uses a different judge, and an Anthropic judge may favor the house style. The resulting scores are not comparable with the benchmark's leaderboard.